# Who does what: dividing App Attest setup for Claude among three parties

App Attest is the Apple service with which each installation proves it is a genuine, unmodified build of a registered app. Claude for Foundation Models, a beta Swift package for the OS 27 betas, uses it so that an app can call Claude without carrying a key. The work falls to a Console admin, an app developer and the package itself.

## The Claude Console admin

Only someone with the admin role in the Claude Console organization can do this part. At `platform.claude.com/keys/app-integrations`, the admin clicks **Create app integration** and fills in:

- a name;
- the workspace that pays for the app's usage, a choice that is permanent and must not be a workspace with Anthropic Human Review turned off;
- the Apple Developer Team ID;
- one or more bundle IDs, up to 32.

The admin then copies the `clid_...` client ID from the integration's **Overview** tab and hands it over.

## The app developer

In Xcode, the developer adds the **App Attest** capability to the app target under **Signing & Capabilities**, then supplies the client ID:

```swift
let model = ClaudeLanguageModel(
  name: .sonnet5,
  auth: .appAttest(clientID: "clid_...")
)
```

## The package

Everything at run time is automatic. When the app first uses Claude on a physical device, it asks Anthropic for a challenge, attests the device with Apple's `DCAppAttestService`, and swaps the verified attestation for a short-lived access token whose usage is billed to the chosen workspace. The package also fetches new tokens when old ones expire, so nobody on the team writes attestation code.